# Code review: a Git Bash path that Claude Code ignores

A teammate on Windows proposed this settings.json change to tell Claude Code which Git Bash to use, and noted that it seemed to have no effect:

```json
{
  "env": {
    "CLAUDE_CODE_GIT_BASH_PATH": "C:\\Program Files\\Git\\git-bash.exe"
  }
}
```

**Comment 1: the file name is wrong.** `git-bash.exe` is the Git for Windows launcher. For `CLAUDE_CODE_GIT_BASH_PATH`, Claude Code accepts four names only: `bash.exe`, `sh.exe`, `bash` and `sh`. Given anything else, it disregards the variable and auto-detects Git Bash as though nothing were set. A nonexistent path is handled the same way. Both cases log a warning, which you can see with `--debug`.

**Comment 2: suggested change.** Run `where.exe git` in PowerShell to identify the installation, and use its `bin\bash.exe`:

```json
{
  "env": {
    "CLAUDE_CODE_GIT_BASH_PATH": "C:\\Program Files\\Git\\bin\\bash.exe"
  }
}
```

**Comment 3: older versions behaved differently.** Before v2.1.219, Claude Code took any existing file as the shell and never checked its name. A path that didn't exist made it exit at startup with `Claude Code was unable to find CLAUDE_CODE_GIT_BASH_PATH path`.

**Comment 4: if the corrected value still isn't used.** Once the file exists and its name is right, suspect endpoint security software: AppLocker, Group Policy software restriction policies, or EDR agents may be interfering. Ask IT to allowlist `claude.exe` and the processes it spawns, including `cmd.exe` and `bash.exe`, in the endpoint protection policy.